**My Java web framework parses JSON request bodies into objects for me. For Claude Managed Agents webhooks, I was going to serialize the object back to JSON and verify that. Same data, so it's fine, right?**

No. The value you give to `.body(...)` on `UnwrapWebhookParams.builder()` has to be the request body exactly as you received it. A version that was parsed and then re-serialized is the wrong input.

Capture the raw body in your handler and hand that to the Anthropic Java SDK's beta `unwrap` method:

```java
var webhookEvent = client.beta().webhooks().unwrap(UnwrapWebhookParams.builder()
    .body(rawBody) // untouched, as received
    .headers(Headers.builder().putAll(requestHeaders).build())
    .build());
```

`requestHeaders` is the request's `Map<String, List<String>>` of headers. Parsing beforehand isn't needed anyway, because `unwrap` parses the event itself along with checking the signature and timestamp.